**Keeping lending positions visible in ERP rules**

To see which assets a crypto organization has deployed in lending protocols, its Tres Finance ERP rules should keep lending transactions apart from swaps and bridges. Tags for LENDING LOCKUP/RETURN therefore belong in their own clearing account instead of sharing the one used for SWAP/BRIDGE. The tres-erp-rule-suggestions skill in the TRES Finance plugin gives this advice and names the dedicated account "Staked Asset".